Fast mode for Claude Opus 5.5 reached another platform on October 22, 2026: Claude Models on Google Cloud (Anthropic managed), the Anthropic-operated Claude API accessed through a Google Cloud project, which launched that day. A week before, on October 15, fast mode had left research preview for Claude Opus 5.5 and no longer required an access request.